`span.outcome_evaluation_ongoing` tells a Claude Managed Agents (beta) client one thing: the grader is still at work. The grader is the evaluator that the harness provisions to score an outcome's artifact against its rubric, and this event is the heartbeat emitted while it runs. Nothing about how the grader is reasoning can be read from the event, because that internal reasoning is opaque.

```json
{
  "type": "span.outcome_evaluation_ongoing",
  "id": "sevt_01ghi...",
  "outcome_id": "outc_01a...",
  "iteration": 0,
  "processed_at": "2026-03-25T14:02:10Z"
}
```